`session` and `deployment` are the values of `reuse` in the reply that your `oauth_exchange` assertion callback gives a self-hosted Claude Managed Agents server. The callback answers with status `200`, and `reuse` says which sessions can use the resulting short-lived model gateway token. `session` is the default and limits the token to the session in the request, which suits a token that names one user. `deployment` lets sessions share the token, so return it only for a token that names your organization and no person.

```json
{ "assertion": "<signed JWT>", "reuse": "session" }
```